Cancelling a Claude Pro, Max, or Ultra subscription is possible at any time, and it is done from the platform where the subscription was started. Each platform has its own cancellation steps: one procedure covers the web version of Claude (claude.ai) and Claude Desktop, another covers Claude for iOS, and a third covers Claude for Android. A subscriber first works out where they signed up and then follows the instructions for that platform.